**Coming from C#, where I passed the tools as a second argument to the runner. Is Java's Claude SDK the same?**

No. The Java version of the beta tool runner takes its tools inside the request parameters, one `.addTool()` call per tool on the builder. With `client` as an `AnthropicClient`, and `getWeather` and `calculateSum` as `BetaRunnableTool` objects, a run against Claude Opus 5.6 looks like this:

```java
BetaToolRunner runner = client.beta()
    .messages()
    .toolRunner(MessageCreateParams.builder()
        .model(Model.CLAUDE_OPUS_5_6)
        .maxTokens(1024)
        .addUserMessage("Is it sunny in Lisbon? And add 12 to 30.")
        .addTool(getWeather)
        .addTool(calculateSum)
        .build());

for (BetaMessage message : runner) {
    IO.println(message);
}
```

The returned `BetaToolRunner` yields `BetaMessage` objects to a for-each loop. Mind the imports: `MessageCreateParams` is in `com.anthropic.models.beta.messages`, while `Model` is in `com.anthropic.models.messages`.